# Decision Guide: Tool or Resource in an MCP Server?

A developer adding a capability to a Model Context Protocol (MCP) server has to choose which building block carries it. The questions below separate tools from resources.

**Who should be in control?** Each of the three MCP building blocks answers to a different party. The application controls resources, the model controls tools, and the user controls prompts, which are instruction templates. If the controlling party is clear, the choice is usually made.

**Is it only information to read?** Choose a resource when the capability is passive, read-only data that serves as context. A database schema, the contents of a file and a set of API documentation all fit, as do retrieving a document, reading a calendar and consulting a knowledge base.

**Does something have to run?** Choose a tool when the model should invoke a function, based on the user's request, and the server should execute it. Database writes, file modifications, calls to external APIs and triggers for other logic are tool work. A flight search is a tool too: the model calls it with arguments and the server queries airlines.

**Can it be stated as one operation?** An MCP tool is a schema-defined interface that does a single thing, with typed inputs and outputs that are clearly defined, and JSON Schema is what MCP uses for validation. Booking a vacation can therefore involve several tools, such as `searchFlights`, `createCalendarEvent` and `sendEmail`.

**Does model control remove the user?** It does not. A tool may require the user's consent before it executes, which helps keep the user in charge of what a model does.

| Need | Building block | Controlled by |
| - | - | - |
| Expose a database schema as context | Resource | Application |
| Write to the database | Tool | Model |
| Offer a "Draft an email" template | Prompt | User |